**Q: I use a `PreToolUse` hook in the Claude Agent SDK to stop destructive shell commands. If that callback hangs and times out, does the command slip through?**

It doesn't. When a `PreToolUse` callback (one that runs before a tool call) exceeds its timeout, Claude Code blocks the tool call. What Claude hears about it depends on your other hooks:

* If every other hook returned nothing or only an `allow` decision, Claude Code tells Claude that the hook didn't respond before its timeout, and the turn continues.
* If another of your hooks already denied the call, Claude still receives that hook's reason, and the timeout text can follow it.

Versions before Claude Code v2.1.210 reported the timeout to Claude as a user rejection instead.